**`clearParticipant`, `clearImage` and `clearWebView` in Zoom Layers**

`clearParticipant`, `clearImage` and `clearWebView` remove drawn elements in the Zoom Apps SDK Layers API. Per the partner-built Zoom plugin's Layers API reference in Anthropic's knowledge-work-plugins repository, `clearParticipant` takes `participantUUID` rather than the deprecated `participantId`. `clearImage` takes the `imageId` returned by `drawImage`. `clearWebView()` hides the webview, and the app keeps running.

```javascript
await zoomSdk.clearParticipant({ participantUUID: 'uuid' });
await zoomSdk.clearImage({ imageId: 'id-from-drawImage' });
await zoomSdk.clearWebView();
```